**Questions and answers: judging records in the claude-for-manufacturing consolidated dataset**

*Why would recorded run hours be doubted?* The dataset's contract observes that many ERPs close an operation by posting its standard time instead of the time actually taken. The `actuals_confidence` column on `operation_actuals` therefore holds either `recorded` or `probable_standard`, the second being the result of this backflush check.

*What sets `probable_standard`?* Two tests run in code, and either is enough. In one, actual run hours divided by quantity falls within 1% of the routing's run standard for that part and operation, once both are in the same unit; the conversion is shown, used for the comparison alone and never written back to either tab. In the other, two or more work orders for the same part and operation agree on run hours per unit within about 1%, which is tidier than real shop time.

*Are flagged rows removed?* No. They remain on the tab and are shown, and `confidence_reason` must give the arithmetic: which work orders, which figures and how far apart. The `quote-build` skill never ranks them above a geometry-derived estimate, since, in the contract's words, "they may be the routing wearing a work order number."

*How is an NCR's part label tested?* An export of NCRs (nonconformance reports) lands on the `ncrs` tab, which joins on production work order, part and lot. There the NCR's part is checked against the ERP's part for the cited work order, and its date against that order's first recorded output.

*Does the tab replace the export?* It does not. `ncr-writeup` and `root-cause-capa` still read the raw export for the record as written and use the tab to judge the label.